**Ask the stream, not the thread, in Python, TypeScript and Ruby**

Once a streamed turn on a Claude API message thread (beta, header `message-threads-2026-08-12`) is complete, you usually want the reply as a single message. Developers coming from C#, Go, Java or PHP look for it on the thread helper. Python, TypeScript and Ruby place it on the object that represents the stream, under a different name in each language:

```text
Python:      stream.get_final_message()
TypeScript:  stream.finalMessage()
Ruby:        stream.accumulated_message
```